**Upgraded our C# classifier to Claude Haiku 5.5 and now get a 400. The last item in `Messages` is an `AssistantMessageParam` that starts the answer for Claude. Related?**

That trailing message is the cause. Ending the input with an assistant message is called prefilling, and Claude Haiku 5.5 doesn't support it: such requests return a 400 error. The same holds for Fable 5/5.1/5.2, Mythos 5/5.1/5.2, Opus 4.6+ and Sonnet 4.6+, so moving to one of those models won't bring the technique back.

Remove the trailing `AssistantMessageParam` from the request. To control the shape of the answer, use structured outputs, which the Anthropic C# SDK sets through `OutputConfig.Format`.